**Q: Claude Code showed "Repeated 529 Overloaded errors" after three attempts. Isn't it supposed to retry ten times?**

Ten is the default for `CLAUDE_CODE_MAX_RETRIES`, the variable that sets how often Claude Code retries failed API requests, but `529` overloaded errors can end the retrying before that count is reached. Your case matches one example of this: when you use an API key on an Opus model, Claude Code stops at the third `529` and shows "Repeated 529 Overloaded errors".

Setting a fallback model changes the outcome. With one set, Claude Code switches to that model instead of showing the error. If the session is unattended and needs to wait through a longer outage, the variable intended for that is `CLAUDE_CODE_RETRY_WATCHDOG`.